**Remembering the call while dropping the response**

An agent benefits from knowing which files it has already opened even when their full text no longer needs to occupy the context window. On the Claude API this is possible because a call and its output live in separate blocks. The `tool_use` block, holding the tool name and input, can be kept, while the matching old `tool_result` block is swapped for a brief placeholder. The large body disappears and the history of the call survives. This technique is called tool-result clearing.